After moving her podcast-transcoding agent from `claude-sonnet-4-6` to `claude-opus-4-7`, a developer sees every request start out slightly larger, although her prompt has not changed. The agent lets Claude ask for shell commands.

Part of the change comes from the bash tool, the client tool through which Claude requests commands that the application runs. Its definition adds input tokens to the request, and the amount depends on the model:

| Model | Added input tokens |
| --- | --- |
| Claude 4.7 and later models, Claude Mythos Preview | 325 |
| Claude 4.6 and earlier models | 244 |

Her upgrade crosses that line, so the definition costs 81 more tokens. Neither figure is the whole overhead. The tool use system prompt, which is sized per model and applies whenever any tool is present, is counted in addition to the 325 or 244.